Sampling, root directory lists and logging are deprecated in version 2026-07-28 of the Model Context Protocol (MCP) specification. The first two are Client Features, the component covering what clients provide. Logging is one of the Utilities, the component for cross-cutting concerns. Other members of those components carry no deprecation: elicitation is still a client feature, and argument completion and pagination are still utilities.